**Making `ANTHROPIC_API_KEY` readable in `Program.cs`**

An Anthropic API key saved in .NET user secrets has to be loaded into configuration before the C# Model Context Protocol (MCP) example client can use it. The client adds two configuration sources, environment variables and user secrets, to an application builder, and later looks the key up by name. The namespaces it imports are `Anthropic`, `Microsoft.Extensions.AI`, `Microsoft.Extensions.Configuration`, `Microsoft.Extensions.Hosting` and `ModelContextProtocol.Client`. The builder comes from `Host.CreateApplicationBuilder`:

```csharp
var builder = Host.CreateApplicationBuilder(args);
builder.Configuration.AddEnvironmentVariables().AddUserSecrets<Program>();

var apiKey = builder.Configuration["ANTHROPIC_API_KEY"];
```